An insurance-quote assistant behaves well in staging but misses the cache in production, so a developer copies a staging response `id` into a production request, hoping to see how the two prompts differ. The reply is `previous_message_not_found`. The feature involved is cache diagnostics on Claude's Messages API, which compares a request against the earlier one named in `diagnostics.previous_message_id`.

The earlier request must have run in the same organization and the same workspace as the current one. If staging and production use separate workspaces, the stored fingerprint of the staging request is out of scope and no comparison takes place. The result says nothing about whether the prompt changed. To diagnose production, the developer should send consecutive requests within the production workspace, include `diagnostics` on each, and chain each response's `id` into the following request.